**Do projects survive a move from a personal Claude account to an organization? One of mine got switched to the new beta version.**

Most do. Moving into a Team or Enterprise organization brings your projects, project instructions, and files, and that covers projects created through Cowork or used with it. The exception is the new version of projects (beta): projects on it don't move, and neither do the chats in them. For a project that Anthropic switched to the new version, like yours, only the earlier version comes across. It arrives as an archived project containing the chats from before the switch, so chats in the new version stay behind.